**Q: So in Anthropic's long-horizon coding agent demo, once Playwright has run a frontend test, the agent can just flip that test to passing, right?**

Running Playwright is not enough. In the archived repository anthropics/riv2025-long-horizon-coding-agent-demo, the function `_validate_test_result_modification()` in `src/security.py` enforces test verification. For a frontend test, the agent must first run Playwright, which saves two files: the screenshot `screenshots/test-id.png` and the console output `screenshots/test-id-console.txt`. The agent must then open both files with its `Read` tool. Only after both reads can it mark the test as passing in `tests.json`, the file in the generated app's root that tracks which tests pass or fail.